A project's `.claude/settings.json` and `.claude/settings.local.json` have no effect on the permission mode that a conversation starts in under the Claude Code VS Code extension. The extension never reads either file for that decision. The permission mode controls which actions Claude can take without asking first. For its starting value, the extension looks instead at `claudeCode.initialPermissionMode` in VS Code settings, the mode last picked in the mode indicator, `permissions.defaultMode` from managed settings or `~/.claude/settings.json`, and the built-in default.